When accuracy counts for more than cost in an application, the first Claude model tested should be a highly capable one. The same holds for scientific and mathematical applications, for complex reasoning, for work needing nuanced understanding, and for advanced coding or agents that act with high autonomy. In these cases the implementation begins on Claude Opus 5.6, which is the opening step of the capability-first approach on Claude Platform.